**`CLAUDE_CODE_DISABLE_ADAPTIVE_THINKING`**

`CLAUDE_CODE_DISABLE_ADAPTIVE_THINKING` set to `1` lets Claude Code use a fixed thinking budget on Opus 4.6 and Sonnet 4.6. It matters because on models with adaptive reasoning, Claude Code ignores the number itself in a positive `MAX_THINKING_TOKENS` value; adaptive reasoning controls thinking depth instead. Fable models, Sonnet 5 and later, Haiku 5.5, and Opus 4.7 and later always use adaptive reasoning and have no fixed-budget mode.

```
CLAUDE_CODE_DISABLE_ADAPTIVE_THINKING=1
```